Two kinds of authentication are needed when a Zoom standup bot both acts as a chatbot and calls the Team Chat APIs. Client Credentials cover the chatbot side, and the Team Chat APIs take User OAuth or S2S, meaning server-to-server. The Zoom plugin in anthropics/knowledge-work-plugins sets out this arrangement in its rivet-sdk skill, pairing the Rivet modules `ChatbotClient` and `TeamChatClient` in the scenario called "Team Chat Standup Bot with Channel Intelligence".